`"excluded"`, as a value of the web fetch tool's `response_inclusion` parameter (`web_fetch_20260318` or later), has two limits on the Claude API. First, token usage stays the same, because Claude reads the output of the code and not the blocks that were dropped. Second, it leaves certain results alone. Results of direct fetch calls, and results of code execution calls that paused before completing, are always returned in full so that the application can send them back in the next request.